Anyone who already has an MCP tunnel in claude.ai and is about to configure the Claude Enterprise tunnel stack can check three things on the tunnel's page. Is a **Connect tokens** section missing? Does **Beta token** appear? Is there a **Beta** badge? A yes to any of these identifies a research preview tunnel, and the instructions to read first are those for upgrading from research preview.